An OpenTelemetry destination in the Claude API can end up covering every workspace of the organization, or none, after a single update. The old workspace list is not carried over when the coverage type changes and no list is supplied. Switching to `exclude` this way means all workspaces are covered, and switching to `include` means no workspace is covered until you add one. This happens when the update changes the `workspaces` type and omits `workspace_ids`.

```json
{ "workspaces": { "type": "exclude" } }
```